**Verifying mounts and outputs**

Was the right repo attached, and did the agent leave a file in `/mnt/session/outputs`? A Developer or Admin can answer both for a Claude Managed Agents session without code, though other roles have no access. The same place shows mounted files, the skills found under `/workspace/skills`, and memory stores along with each session's memory changes. Open the Console session viewer, bring up the Inspector side panel, and select **Resources**.